**First time doing a preserved-thinking migration, and I'm tempted to open the compaction code and start patching. What comes before that?**

Establish three things first: the scope, a quality bar and a baseline. Preserved thinking is the Claude API check, on models such as Claude Fable 5.2 and Claude Opus 5.5, that replayed `thinking` blocks still match the conversation that produced them. Scope is the files or directories named for the work, or otherwise every place that builds the `system` prompt, `tools` array and `messages` array between requests. Take all three answers from the request and the repository where possible, and ask the person who owns the project for the rest. State them at the top of the migration report. The baseline may be marked as pending at first, until it has been measured.